**Raising the event read limit on Kubernetes**

A self-hosted Claude Managed Agents server on Kubernetes can read larger threads into memory once it has more than the chart's default 6 GiB. Increase the memory limit, increase `server.goMemLimit` as well if it has been set, and apply the change. Applying means running `helm upgrade` from the installed release's archive with every values file and `--set` value now in use, then restarting the servers:

```bash
kubectl -n cma-server rollout restart deployment -l anthropic.com/role=server
```

The chart value that holds the memory limit is `server.resources.limits.memory`.